The Verification Portal is Anthropic's site for applying to programs. When a software vendor gives a customer a link to apply for zero data retention or Enterprise Frontier Safeguards (beta) on Claude requests sent through the vendor's product, that link opens this portal. Inside it, the vendor is labeled a "platform" or "partner". The application is intended for established organizations that Anthropic can verify from public records. Anthropic reviews every application, and a review can take several weeks.